**Update first to guard a skill's injected commands in Claude Code**

On Claude Code versions before v2.1.332, the shell commands a skill injects while loading execute with no call to the hook meant to check them. For that reason the order is to update first, in the desktop app and VS Code extension too, and add the hook afterward. The `requiredMinimumVersion` option is the way to enforce a version floor. The hook event with this v2.1.332 minimum is `PreSkillShellCommand`.